**Q: Just checking: under the initiating-coverage skill, a chart attributed only to "Company data" fails review, right?**

A: Right. The skill's quality checklist in Anthropic's anthropics/financial-services repository marks citations as critical and says a generic "Company data" is not enough. Every figure needs a specific source with document name and date, every table needs a specific source with a document reference, and key statistics in the text need footnotes. The initiation report then ends with a "Data Sources & References" page that lists all sources used, organized by category such as SEC Filings and Earnings Transcripts. Each entry on that page has a date and, where applicable, a clickable hyperlink.